mcp-integration is the plugin-dev skill for bringing external services, APIs, databases or tools into a Claude Code plugin through Model Context Protocol (MCP) servers. Part of Anthropic's Plugin Development Toolkit, it covers server configuration in `.mcp.json` versus `plugin.json` and the expansion of environment variables, including `${CLAUDE_PLUGIN_ROOT}` and user variables. Further topics are MCP tool naming and usage in commands and agents, authentication patterns (OAuth, tokens, env vars), integration patterns and performance optimization.